A data analyst named Tomás rarely writes regular expressions, and he needs a way to say "any amount of space here" or "either this word or that one" in a rule that watches commands.

Rules in the hookify plugin (anthropics/claude-plugins-official) show a message when a regex pattern matches, and its writing-hookify-rules skill lists the common metacharacters, meaning symbols with a special role in a pattern:

- `\s` matches whitespace: space, tab or newline.
- `\d` matches a digit, 0-9.
- `\w` matches a word character: a-z, A-Z, 0-9 or _.
- `.` matches any character.
- `+` means one or more.
- `*` means zero or more.
- `?` means zero or one.
- `|` means OR.

For any amount of space, including none, Tomás writes `\s*`; for at least one whitespace character he writes `\s+`. For a choice between words he uses `|`, as in `(eval|exec)\(`.